The `type` field on each content block is what code should use to find the answer in a Claude Haiku 5.5 response. Position is unreliable: adaptive thinking is on by default, so one or more `thinking` blocks can come first, even if the request says nothing about thinking. This is a behavior change from Claude Haiku 4.5, and it affects any Claude API client that treats the first content block as the model's answer.